A custom Agent Skill, meaning one you package yourself to extend Claude, exists only on the surface where it was uploaded. If it went to claude.ai, it must be uploaded separately to the Claude API, and if it went through the API, it is not available on claude.ai. Running it in both places takes two uploads, each managed on its own. On the API side the upload is workspace-wide, so all workspace members can access the Skill.